**Q: I set every disable key I could find for Claude Desktop on Microsoft Foundry. So Anthropic's servers never see our conversations now, correct?**

Incorrect, unfortunately. In Claude Desktop on third-party (3P), keys such as `disableEssentialTelemetry`, `disableNonessentialTelemetry`, `disableNonessentialServices`, and `disableAutoUpdates` govern only the app's own telemetry, update, and non-essential service connections. They have no effect on how your inference provider handles conversation content at the endpoint.

On Microsoft Foundry, the Claude models run in an Anthropic-operated service, so conversation content reaches Anthropic-operated infrastructure whatever these keys say. That also applies to the Claude API, Claude Platform on AWS, and Claude Models on Google Cloud (Anthropic managed).